`fallback_message` marks a response in which a fallback model ran under server-side fallback, the Claude API beta for retrying refusals on another model. What it means depends on the outcome. Alongside a refusal, the entry shows that the fallback model declined too, so rephrase the request. Alongside an answer from the fallback model with no `fallback` block, it shows that sticky routing sent the turn directly to that model, and that no model declined.